Seat spend limits cap usage credit spending for all users within one seat tier, and they exist only on seat-based Claude Enterprise plans. An Owner or Primary Owner selects the "By group" tab, which lists Standard seats and Premium seats, clicks the "..." icon next to the current limit, and chooses "Edit limit". In the modal, "Set dollar amount" accepts a figure and "Unlimited" removes the limit for that seat type. Clicking "Set limit" saves the change.